To be asked which files Claude Code should generate for a codebase, including CLAUDE.md, skills, and hooks, a user can turn the `/init` command into an interactive setup flow. The order is a question about files, then exploration of the codebase, then writing. The environment variable behind this flow is `CLAUDE_CODE_NEW_INIT`, given the value `1`, for instance under the `env` key of `~/.claude/settings.json`.

```json
{
  "env": {
    "CLAUDE_CODE_NEW_INIT": "1"
  }
}
```